A policy analyst faces several hundred pages of public comments and needs a finished summary. She wants to state the goal once and understand how such a large pile would be handled.

Claude Cowork, Anthropic's agentic AI system for knowledge work, is built for creating finished work: the user gives it an objective and it manages the rest, even when the task is large and complex. It breaks a big job into parts that run at the same time. Each part has its own subagent, a separate instance of Claude that takes one part of the job, completes it, and reports back. Anthropic says this is how Claude gets through large amounts of information quickly. Claude also sets a plan at the start of a large task and can check its own results against that plan as it goes.